`listener_notification` is the WebSocket message that the email-agent demo (anthropics/claude-agent-sdk-demos) sends when a listener, an event-driven TypeScript script, is triggered. The Listeners specification gives it the fields `type`, `listenerId`, `listenerName`, `priority`, `message` and `timestamp`. The `priority` value is "low", "normal" or "high". An `email` object with `id`, `from` and `subject` is optional.

```typescript
{
  type: "listener_notification",
  listenerId: string,
  listenerName: string,
  priority: "low" | "normal" | "high",
  message: string,
  email?: {
    id: string,
    from: string,
    subject: string
  },
  timestamp: string
}
```